**Q: I'm new to skills for Claude. What files does one actually need?**

Only one file is mandatory. The writing guide in the skill-creator skill, part of Anthropic's `anthropics/claude-plugins-official` repository, describes a skill as a directory containing a required `SKILL.md`. That file has two parts: YAML frontmatter, in which `name` and `description` are required, and Markdown instructions.

Everything else counts as optional bundled resources, sorted into three folders. The `scripts/` folder holds executable code for deterministic or repetitive tasks. The `references/` folder holds docs that are loaded into context as needed. The `assets/` folder holds files used in the output, such as templates, icons and fonts.